**Q: We sell a chat product built on Claude where customers type anything and get free-form replies. If we get approved for Enterprise Frontier Safeguards, all our customers are covered too, aren't they?**

They aren't. Your product is a promptable offering, meaning that people outside your company prompt the model and get open-ended responses. The application for Enterprise Frontier Safeguards (EFS, in beta) covers your internal use but not a product of that kind.

Each customer has to apply on its own, either for EFS or for Legacy zero data retention (Legacy ZDR). The exception is when Anthropic permits your company to check eligibility itself. These rules apply when you apply from Claude Platform, Claude Platform on AWS, or Claude Models on Google Cloud (Anthropic managed).